**Two drafts of a support request, compared**

A developer uses server-side fallback (beta, `server-side-fallback-2026-07-01`) with `claude-fable-5-1` on the Claude API. The `fallbacks` field asks the API to retry a refused request on another model, yet one response came back as a refusal anyway. Here are two ways to ask support about it.

*First draft:*

> Fallback didn't work for us this morning. Can you take a look?

Nothing in this message points to a particular call or shows what the response reported.

*Second draft:*

> A request to `claude-fable-5-1` with `fallbacks` set returned a refusal. The request ID and the response's `stop_details` are pasted below.

The second draft supplies the two items to send for a server-side fallback problem: the request ID and `stop_details`.

Two checks before sending may make the message unnecessary.

First, open `usage.iterations` in the response. Each model that ran appears there in order, which shows whether a second model was tried at all. A `fallback_message` entry in a response that is still a refusal means that a fallback model ran and declined too, and the fix is to rephrase the request.

Second, look up what the requested model may fall back to. Call `GET /v1/models/{model}` for `claude-fable-5-1` with the `server-side-fallback` beta included, and read `allowed_fallback_models`. This matters when the request set `fallbacks` to `"default"`, because the refusal's category might have no recommended model that you can access. If the model has permitted fallback models, try naming them in `fallbacks` instead.

Should neither check explain the refusal, send the second draft.